**Q: Is it safe to just run the EFS setup file on Google Cloud and fix whatever breaks afterward?**

Check your organization policies first. Customer-owned storage, part of Enterprise Frontier Safeguards (EFS, in beta), keeps a workspace's Sealed Safety Data in a bucket in your own cloud account. On Google Cloud, a Terraform setup file builds that bucket, and your Google Cloud organization's policies have to permit two things: creating the file's resources, and giving Anthropic access to the bucket. Review both before you apply.

When a policy needs editing, leave some time between the edit and the apply. A policy change can take up to 15 minutes to take effect, so an apply started immediately may still meet the old rule.